**Adjusting effort per turn can cost the cache**

An agent raises its effort level for hard questions and lowers it for easy ones within one cached Claude API conversation, then finds that each request is a prompt cache miss. Altering the thinking setup from turn to turn can lead to the same outcome. The fix is to choose both at the start and hold them until the conversation ends. The two items to freeze are the thinking configuration and `output_config.effort`.